**Per-episode figures and their blind spot**

Per-episode figures give one total for tokens, cost and time across a whole agent run. In an agentic eval of a Claude application they are not enough, because a slow tool and a slow model produce the same long duration. The eval therefore also needs a per-call breakdown, in which tokens, cost and timing are recorded for each model call and for each tool call within the episode.